While refactoring a forked agent, a contributor finds a line in the startup script that hard-sets a directory path for a child process. It looks redundant, and he asks whether he can delete it.

In Anthropic's archived riv2025-long-horizon-coding-agent-demo, that line is a bug fix. LEARNINGS.md records that the variable `PROJECT_ROOT` was not set in the subprocess environment, and that this change was applied to `bedrock_entrypoint.py`:

```python
env['PROJECT_ROOT'] = '/app'
```

The notes regard the applied change as incomplete. The root fix they describe as still needed is to make this the default behavior in `claude_code.py`, rather than requiring `bedrock_entrypoint.py` to set the variable explicitly. So the contributor should keep the line until his fork gives `claude_code.py` that default. The repository is no longer maintained and will not receive further bug fixes.